**Q: I've been transferred from chatbots to humans before and had to explain everything again. I assume a sales rep at Anthropic starts from zero after the buying agent hands me over?**

Carl Johnson, a sales development leader at Anthropic, described the opposite in his September 30, 2026 article. The buying agent, a Claude-powered chat agent built on Claude Managed Agents (beta), passes larger or more complex deals to a rep along with the full conversation details. In Johnson's words, "A rep starts the conversation already knowing what the customer needs, what they've been told, and how we can best help them." The rep therefore begins with three things in hand: your needs, the answers you've already received, and how Anthropic can best help.